**`jwks.inline`**

`jwks.inline` is nested under the `jwks` attribute, which describes how a federation issuer's signing keys are obtained, in the `anthropic_federation_issuers` data source of the Anthropic Terraform provider. It has a single attribute, `keys`. That attribute is a read-only String, and it holds inline JWK (JSON Web Key) objects for the issuer.